**Q: A teammate says there's one universal fix for `` `tool_result` blocks must come before other content `` on the Claude Messages API: sort the blocks in the last message. Is that right?**

A: Sorting covers only one of two cases. This 400 error means that content such as text or an image precedes a late result, which is a `tool_result` block sent after an async call's first, running result. The repair depends on where that content sits.

If it shares a `user` message with the late result, your teammate's approach works: move that message's `tool_result` blocks ahead of it.

If it occupies its own `user` message directly before the late result, sorting one message changes nothing, because the API merges consecutive `user` messages. Move that content after the results, or drop it.